**If I make a personal Claude API key, what permissions does it have, and does it keep working after I quit?**

A personal key is a Developer API key linked to your own account, so requests made with it act as you and carry your roles. Where it works depends on how it was scoped in the Claude Console: either in a single workspace, or in the workspaces where your role permits API use.

It doesn't survive your departure. Once you leave the organization, or someone removes you from it, the key stops working. If teammates or unattended jobs depend on it, move them to a service account key before you go.